**Permanently removing a project document with the Compliance API**

The Claude API includes a Compliance API, and one of its endpoints, Delete project document, removes a project document for compliance purposes. The removal is a hard delete, which means the document is deleted permanently.

The endpoint lives on `https://api.anthropic.com`. A client sends a request with the HTTP method DELETE to this path:

```
/v1/compliance/apps/projects/documents/{document_id}
```

The braces mark the endpoint's only path parameter. `document_id` is a string, and its value is the document's tagged ID. A tagged ID for a project document looks like `claude_proj_doc_abc123`. Substituting that example into the path gives the full request target:

```
DELETE https://api.anthropic.com/v1/compliance/apps/projects/documents/claude_proj_doc_abc123
```

Each call names one document through the URL. The project that holds the document does not appear as a parameter in the path, so the document ID alone identifies what gets deleted.

When the call succeeds, the API answers with status 200 and a small JSON object. Its `type` field holds the constant string `"claude_project_document_deleted"`, which serves as confirmation that the deletion took place.

Because the hard delete is permanent, the ID deserves a check before the request goes out. If the URL carries the ID of a different existing document than the one intended, the request targets that other document.